A team that wants its workspaces and service accounts defined in Terraform configuration, or that wants the agents, environments, and vaults of Claude Managed Agents defined the same way, can do both with one tool. That tool is the Anthropic Terraform provider. It covers resources in an Anthropic organization as well as Claude Managed Agents resources, and its GitHub repository is anthropics/terraform-provider-anthropic.